# Bullet Lists and Numbered Lists in `docx`: A Comparison

In the `docx` JavaScript library, bullet lists and numbered lists are declared in the same place, the `numbering: { config: [...] }` array of the Document. Each entry has a `reference` name and a `levels` array. The values below come from `docx-js.md`, the docx skill tutorial in the resume-generator demo of `anthropics/claude-agent-sdk-demos`.

| Property of level 0 | Bullet list | Numbered list |
|---|---|---|
| `format` | `LevelFormat.BULLET` | `LevelFormat.DECIMAL` |
| `text` | `"•"` | `"%1."` |
| `alignment` | `AlignmentType.LEFT` | `AlignmentType.LEFT` |
| indent | `left: 720, hanging: 360` | `left: 720, hanging: 360` |
| example `reference` | `"bullet-list"` | `"first-numbered-list"` |

Apart from the name, only `format` and `text` differ between the two definitions:

```javascript
{ reference: "bullet-list",
  levels: [{ level: 0, format: LevelFormat.BULLET, text: "•", alignment: AlignmentType.LEFT,
    style: { paragraph: { indent: { left: 720, hanging: 360 } } } }] },
{ reference: "first-numbered-list",
  levels: [{ level: 0, format: LevelFormat.DECIMAL, text: "%1.", alignment: AlignmentType.LEFT,
    style: { paragraph: { indent: { left: 720, hanging: 360 } } } }] }
```

For numbered lists, the reference name also decides how counting proceeds. Each reference creates an independent numbered list. Paragraphs that keep using the same reference continue the count, so 1, 2, 3 is followed by 4, 5, 6. Switching to a different reference restarts at 1. The tutorial shows this with a third entry, `"second-numbered-list"`, whose level settings match those of `"first-numbered-list"` and whose first item starts at 1 again because the name is different. Its instruction is to give every separate numbered section a unique reference name.